**`AnthropicLimitedAccess` sounds pretty restrictive. Surely someone with that managed policy on Claude Platform on AWS can't pull batch output or read session conversations?**

They can do both. `AnthropicLimitedAccess` contains a `Get*` wildcard, as do `AnthropicReadOnlyAccess` and `AnthropicInferenceAccess`. That wildcard matches `GetBatchInference`, which covers downloading batch results as well as reading batch metadata, and `GetSession`, which covers a session's event stream (its conversation history), resources and threads.

A fourth managed policy also reaches session history by a different route: `AnthropicSelfHostedEnvironmentAccess` names `GetSession` explicitly. When you work out who can see conversations, count holders of all four policies.